**Describing each tool parameter in JSON Schema (Python Agent SDK)**

Giving every parameter of a custom tool its own description in JSON Schema was made possible by version 0.1.52 of the Claude Agent SDK for Python. Two parts of the SDK gained the capability in that release: the `@tool` decorator and `create_sdk_mcp_server`. The mechanism they began to recognize for carrying those descriptions is Python's `typing.Annotated`.